**Same endpoint, two opposite outcomes: why?**

*I called Delete project in the Compliance API on two Claude Enterprise projects. One went away with everything in it, and the other returned 409. What explains the difference?*

They are probably different kinds of project, which the `is_coordinated` field reveals. A classic project (`false`) bundles chats, and Delete project refuses it with 409 for as long as any chat is attached. A project in the new projects experience (`true`) holds remote sessions instead of chats. Deleting it also removes those remote sessions, its attachments, and the memory that Claude keeps for it, although some content can be left behind, such as published artifacts. A new-experience project can return 409 too, when a session blocks the delete. The call needs the `delete:compliance_user_data` scope, and a successful delete is permanent.